A math homework service wants its cost dashboard to split each reply's billed output into reasoning and everything else. The developer has been estimating the split by counting characters in the visible answer and subtracting from the total.

The Messages API reports the number directly. Since May 27, 2026, responses include `usage.output_tokens_details.thinking_tokens`, which states how many of the billed output tokens were extended thinking. The count is a portion of the billed output tokens, so the dashboard should show it as a share of that total. No beta header is required.

Streaming needs one precaution. When a response is streamed, the breakdown appears only on the final `message_delta` event. Code that looks for `thinking_tokens` on earlier events will not find it, so the service should record the value from that last `message_delta`.